Vanta's integration with Claude, built on the Model Context Protocol, lets users query audits, controls, and evidence directly, according to the company's listing in Anthropic's Powered by Claude directory. Users can also automate reporting and accelerate audits. The listing says the result is trust management that is faster, more transparent, and accessible to both technical and non-technical stakeholders.